An app that wants agents to join cobrowse sessions with its own code, instead of the 6-digit PIN that Zoom generates, can supply one of 1-10 letters and numbers. The app first enables the option in the JWT (JSON Web Token) payload:

```json
{
  "enable_byop": 1,
  ...
}
```

It then hands over the code through `customPinCode` at session start, for example `session.start({ customPinCode: 'MYPIN123', sdkToken: token })`. In the Zoom Cobrowse SDK this mode is named Bring Your Own PIN, abbreviated BYOP.